# Review Checklist for Claude Code Plugin Agent Frontmatter

A Claude Code plugin agent keeps its settings in YAML frontmatter at the top of a Markdown file. A reviewer can test a draft against these checks, which come from the agent-development skill in Anthropic's plugin-dev toolkit (repository anthropics/claude-plugins-official).

**Check the `name`.** This required identifier is used for namespacing and invocation. It must run 3-50 characters, contain only lowercase letters, numbers and hyphens, and begin and finish with an alphanumeric character. The skill's failing cases are `ag` (too short), `-agent-` (hyphens at the start and end), `my_agent` (an underscore) and `helper` (too generic). Names that it approves include `security-analyzer`, `api-docs-writer`, `test-generator` and `code-reviewer`.

**Check the `description`.** This field defines when Claude should trigger the agent. Confirm that it names 2-4 trigger scenarios and accounts for different phrasings of one intent. It should address proactive triggering, where the assistant invokes the agent itself, as well as reactive triggering, where the user asks for it. It should also say specifically when the agent is not to be used.

**Check the `color`.** The value is required and must be `blue`, `cyan`, `green`, `yellow`, `magenta` or `red`. Since it identifies the agent visually in the UI, different agents in one plugin should have distinct colors, and similar agent types should have consistent ones.

**Check `tools`.** An absent `tools` field is valid, but the agent then has access to all tools. The skill advises the principle of least privilege, so look for an array limited to the minimum needed, written in this form:

```yaml
tools: ["Read", "Write", "Grep", "Bash"]
```